Twice a year, a calendar reminder tells the developer at a Brooklyn brewery to shift a job by one hour, so that the agent posting tomorrow's tap list keeps running at 8:00 PM after the clocks change.

Moving the job to a scheduled deployment in Claude Managed Agents (beta) makes the reminder unnecessary. A scheduled deployment starts agent sessions from a cron expression and an IANA timezone, and it matches the literal wall-clock time in that zone:

```json
{
  "type": "cron",
  "expression": "0 20 * * *",
  "timezone": "America/New_York"
}
```

This schedule targets 8:00 PM New York time under EST and under EDT alike, with no seasonal edits. Actual execution adds jitter of up to 15 percent of the interval between runs, at least 5 seconds and at most 9 minutes. Wall-clock matching causes trouble only near the clock change itself, where nonexistent times are skipped and repeated times fire twice.